**We've used GitLab for years and I'm evaluating the agent features. Does GitLab Orbit only look at source code?**

No. GitLab's Claude Marketplace listing says GitLab Orbit maps four kinds of things: your code, work items, pipelines, and deployments. Source code is one of them, alongside the tracked work, the pipelines, and what has been deployed. Orbit is the GitLab component that keeps Claude-powered agents grounded in a team's context, and the listing explains that the mapping exists so that "agents act on real lifecycle context instead of guesswork." It adds that this means less rework. The reduction in rework is GitLab's claim in the listing, which attaches no figure to it.